# Worked example: assembling a Group A reading guide

Suppose `k12-lesson-differentiation`, a skill in anthropics/k12-teacher-skills, is tiering an English language arts reading lesson with three tasks: a first read, a central-idea organizer and a summary.

**Format.** A reading lesson gets a reading guide: text excerpts if needed, annotation prompts, comprehension tasks and a response prompt. A writing lesson would instead get a writing frame (mentor text excerpt if the lesson has one, planning organizer, drafting space with scaffolds), and a combined lesson would place reading tasks before writing tasks.

**Vocabulary.** The glossary comes from `from_shared: vocabulary`. The renderer formats the term–meaning pairs, so no pipe-character table goes into a `text` field.

**Tasks.** Each task is pulled from shared content rather than re-typed, so its wording matches on all three tiers:

```json
{"type": "from_shared", "key": "t1", "label": "1"}
```

A workspace block follows each one, and `t2` and `t3` repeat the pattern. Writing space is automatic, so no answer boxes are added.

**Scaffolds.** Group A is the Below tier, the only tier with scaffold blocks above its tasks, at most one per task. Under the fade in rule R7, Task 1's block may pair a primary and a secondary scaffold if they are genuinely different modes. Task 2 gets one lighter scaffold. The summary, Task 3, gets none, and the worksheet leaves that intentional absence unmentioned. On Group C, an add-on such as "Go further" gets its own headed section.

**Back to the teacher plan.** Once the guide is final, Group A's Worksheet tasks cell is written in at most 40 words by reading the guide top to bottom. It names "First read (annotation guide), Central-idea organizer, Summary", then the exit ticket, the "If you finish early" task and Reflect. It restates no task text, names nothing unprinted, and borrows nothing from another tier's cell.